"What is this costing us, and are the results worth the investment?" Teams that run Claude Code at scale eventually get asked this pair of questions, one about spend and one about return. An on-demand technical webinar on claude.com is built around answering both of them. Its title is "How to control costs and show ROI for Claude Code on Google Cloud", where ROI means return on investment.